**How are the scope names in the Zoom plugin's granular-scopes reference put together? They look like colon-separated strings and I can't tell what each part means.**

Each name follows the pattern `product:action:resource`, and many add a suffix of `:admin` or `:master`. The reference is a file in the OAuth skill of the Zoom plugin in Anthropic's knowledge-work-plugins repository, and it maps each Zoom API endpoint to the granular OAuth scopes listed for it.

Take `zra:read:list_deals:admin`. The prefix `zra` marks the product, Zoom Revenue Accelerator, `read` is the action, `list_deals` is the resource, and `:admin` is the suffix. Zoom Revenue Accelerator scopes all start with `zra:`. A scope with no suffix, such as `zra:read:deal`, has only the three base parts.